# Writing a policy for a backend that manages user profiles

Suppose a backend service on Claude Platform on AWS creates user profiles, reads and updates them, and issues enrollment URLs. These steps produce its IAM statement.

**Map the calls to actions.**

- `POST /v1/user_profiles` needs `CreateUserProfile`.
- `GET /v1/user_profiles` needs `ListUserProfiles`.
- `GET` and `POST` on `/v1/user_profiles/{id}` need `GetUserProfile` and `UpdateUserProfile`.
- `POST /v1/user_profiles/{id}/enrollment_url` needs `CreateUserProfileEnrollmentUrl`.

`DeleteUserProfile`, which covers `DELETE /v1/user_profiles/{id}`, is left out because this service never deletes.

**Set the resource to `*`.** User profile actions are account-scoped, as `ListWorkspaces` is, and a statement that names a workspace ARN does not grant them.

```json
{
  "Effect": "Allow",
  "Action": [
    "aws-external-anthropic:CreateUserProfile",
    "aws-external-anthropic:ListUserProfiles",
    "aws-external-anthropic:GetUserProfile",
    "aws-external-anthropic:UpdateUserProfile",
    "aws-external-anthropic:CreateUserProfileEnrollmentUrl"
  ],
  "Resource": "*"
}
```

**Name the list action instead of using `List*`.** With `Resource: "*"`, that wildcard would also reach `ListComplianceActivities`, the account-scoped action for the organization-wide audit log. Managed policies that carry `List*` include it too, and a workspace ARN has no effect on it.

**Look for `*File` patterns in the role's other policies.** Action matching is case-insensitive, so `aws-external-anthropic:*File` hits `CreateUserProfile`, `GetUserProfile`, `UpdateUserProfile`, and `DeleteUserProfile` as well as `CreateFile`, `GetFile`, and `DeleteFile`, while skipping `ListFiles`. A denial written that way to keep the service away from files would also cover its profile calls. Replace the pattern with the four Files API actions listed by name: `CreateFile`, `GetFile`, `ListFiles`, and `DeleteFile`.